The tab that an action applies to reaches a custom driver for Claude's beta browser toolset inside the action's input. In the Python and TypeScript SDK example, opening a page, taking a screenshot, and clicking all pass `input.tab_id` on to your browser wrapper. Opening a page yields a `BetaBrowserNavigateResult`, a screenshot yields a `BetaScreenshotResult`, and a click yields no value. The inputs, which follow a `BetaToolsetCallContext` argument, are `BetaBrowserNavigateInput`, `BetaBrowserScreenshotInput`, and `BetaBrowserLeftClickInput`.

```python
page = self.backend.goto(input.url, input.tab_id)
data = self.backend.png_base64(input.tab_id)
self.backend.click(input.target, input.tab_id)
```